Wen's guard script calls an internal web service to decide whether a skill's load-time shell command is safe. One afternoon the service hung, and a cleanup command he meant to stop ran anyway.

That is the default for Claude Code's `PreSkillShellCommand` event (v2.1.332 or later), which fires before injected commands, the shell commands run while a skill loads. When a `command`, `http`, or `mcp_tool` hook fails, for example by exiting 1 with no JSON output, or times out, the command runs unless the hook is one whose failure blocks the action. Wen makes his hook that kind with `onFailure`:

```json
{ "type": "command", "command": "${CLAUDE_PROJECT_DIR}/.claude/hooks/block-rm.sh", "args": [], "onFailure": "block" }
```

One exception exists: in a Code Mode session where Claude has already run code, a timeout blocks the command by default.